**What does the Amazon Q in Connect product manager predict about AI and human support agents?**

Jack Hutton, Principal Product Manager for Amazon Q in Connect, offers a forecast on Anthropic's customer support solutions page: "Businesses will use generative AI, Q included, to tackle ambiguous and highly-fluid self-service use cases." The division of labor he expects leaves human agents free to focus on complex issues that require expertise. Hutton links that to two gains, one for customers and one for staff: enhanced customer satisfaction and employee development. His remark is a prediction about generative AI broadly, with Q named as one example.